A freight forwarding firm shares one of its Slack channels with a second workspace so that two teams can coordinate shipments. Afterward, the tools that Claude can use in the channel no longer match the developer's records, although no script touched them.

Claude Tag supplies those tools through Bundles. A Bundle is a named set of access, such as connectors, repositories, plugins, credentials and domains, attached to a Slack channel or workspace. Sharing a channel with another workspace changes which Bundles apply in that channel, so the act of sharing can explain the mismatch.

A developer who manages attachments with the Claude Tag API (beta, open to Claude Enterprise organizations only) should treat shared channels as their own case. The claude.com admin documentation on attaching to a channel describes the behavior: https://claude.com/docs/claude-tag/admins/attach-to-scope#attach-to-a-channel.